**Choosing the link for an Airwallex payment reminder**

Which link goes into a reminder for an Airwallex invoice depends on its `collection_method`. With `CHARGE_ON_CHECKOUT`, a `hosted_url` exists and serves as the pay link. With `OUT_OF_BAND`, there may be only a `pdf_url`; that gets linked, and the owner is told that payment will come by bank transfer. Because Airwallex invoices offer no tool to notify the customer or send a reminder, the message travels through the owner's mail connector or is returned as copy. Anthropic's small-business plugin defines this handling in its invoice-chase skill.